**`login` in the sample `AuthSystem`**

The `login` method of the sample `AuthSystem` class in Anthropic's guide "Scaling agentic coding across your organization" looks up a user by email and then verifies the password. An unknown email and a wrong password both raise the identical exception. When both checks pass, it returns an access token, a refresh token and the user's id and email.

```python
user = self.db.get_user_by_email(email)
if not user:
    raise AuthenticationError("Invalid credentials")

# Verify password
if not self._verify_password(password, user.password_hash):
    raise AuthenticationError("Invalid credentials")
```